`agent_toolset_20260401` declared with no `permission_policy` falls back to `always_allow` in Claude Managed Agents. Its built-in tools, including `bash`, `write` and `edit`, then execute automatically and ask nobody for approval. The recommended policy for this toolset is `auto`, where the server evaluates each call, but a recommendation is not a default: `auto` applies only when written out. The first object below runs under `always_allow`, and the second under `auto`.

```json
{ "type": "agent_toolset_20260401" }
{ "type": "agent_toolset_20260401", "default_config": { "permission_policy": { "type": "auto" } } }
```